A rubric in Claude Managed Agents (beta) is a markdown document that describes per-criterion scoring for an outcome, the end result that a session works toward. Every outcome requires one. A rubric can group bullet-point criteria under headings, as in this excerpt for a DCF financial model:

```markdown
# DCF Model Rubric

## Revenue Projections
- Uses historical revenue data from the last 5 fiscal years
- Projects revenue for at least 5 years forward

## Output Quality
- All figures are in a single .xlsx file with clearly labeled sheets
```